A teammate pasted a tracing snippet into chat without the top of the file. Now the developer of a wine-cellar inventory app, which has Claude write tasting summaries from Go, must work out where `otel`, `stdouttrace`, `propagation` and `sdktrace` come from.

Console OpenTelemetry tracing with the Anthropic Go SDK uses four OpenTelemetry imports:

```go
import (
    "go.opentelemetry.io/otel"
    "go.opentelemetry.io/otel/exporters/stdout/stdouttrace"
    "go.opentelemetry.io/otel/propagation"
    sdktrace "go.opentelemetry.io/otel/sdk/trace"
)
```

Each has a job in the setup. `otel` provides `otel.SetTracerProvider` and `otel.SetTextMapPropagator`. `stdouttrace` supplies the exporter that prints spans to the console, through `stdouttrace.New`. `propagation` holds `propagation.TraceContext{}`, which must be registered for the SDK to send a `traceparent` header. The last import is aliased: the path ends in `sdk/trace`, and the alias `sdktrace` is what makes calls such as `sdktrace.NewTracerProvider` and `sdktrace.WithSyncer` resolve.